**Four questions about shortening a Claude API prompt to save money**

These answers apply to an eval-driven cost search, in which a team lowers the cost of a Claude-powered app while an eval confirms that quality holds. The figures were measured on representative benchmark evals and should be re-measured on your own.

*Does a longer system prompt always cost much more?*
No. Prompt cost follows the extra actions the text triggers rather than its length. One measured decomposition found that a single additional tool round added roughly a third of the per-case cost, whereas long but inert text was nearly free. That second finding holds only when the text is cached, so confirm that `cache_read_input_tokens` is nonzero in responses before relying on it.

*Our transcripts show no trace of one instruction being followed. Will deleting it help?*
It will not cut cost. Count how often the outputs that the instruction demands appear in transcripts, excluding the prompt's own copies of each marker. A result near zero means the model is ignoring the text. Such dead weight is nearly free while cached, so removing it saves little.

*Where should we look first, then?*
Audit the prompt for instructions that cause redundant work: duplicate lookups, re-deliberation and tool calls the task does not need. Do this before trimming words.

*Is a cap on reply length an easy saving?*
A brevity cap does save money, but it does so by making replies shorter, which trades against reply quality. Whoever owns the product should see that tradeoff, so report the change in median reply length next to the cost figure.